A network engineer at a shipping company plans to remove an entry that blocks some requests in the company's Claude Tag configuration. His change ticket asks what will happen to those requests afterwards, and he is about to write "they all become allowed."

That answer assumes too much. The entry is a Bundle Domain, and the beta Claude API removes it with the Delete Bundle Domain method, `DELETE /v1/organizations/claude_tag/bundles/{bundle_id}/domains/{domain_id}`. Once it is deleted, the requests that it allowed or blocked are decided by what else covers them. The outcome therefore depends on the remaining configuration. The same rule applies when the deleted Bundle Domain was an allowing one: its requests pass to whatever else covers them. For the ticket, he should check what else covers those requests and describe that result.